Transcripts are a data category in Enterprise Frontier Safeguards (EFS, in beta). They are copies of your prompts and responses, and Anthropic writes them in a form your team can read. Transcripts might include requests that never lead to a Safety Case, the record of identifiers and details such as status and policy categories that your team reviews. For that reason, plan who can read your bucket.